**A check to make before picking a provider**

Suppose that your agents rely on particular tools or agent settings, and you are deciding whether a self-hosted Claude Managed Agents server should call the Claude API, a cloud provider or your own model gateway. Certain tools and settings depend on where the model calls go. The thing to review ahead of that decision is feature support by inference provider.